**What is it about the newer Claude web search versions that changes their ZDR status?**

Dynamic filtering is the cause. The web search tool as a feature is eligible for Zero Data Retention (ZDR), although restrictions apply to Covered Models. Versions `web_search_20260209` and later, however, use dynamic filtering by default: Claude runs code to narrow the search results before they enter its context. For that reason those versions are not eligible, by default, for Legacy ZDR, EFS ZDR or HIPAA readiness.

Filtering can be switched off without dropping to an older version. Put this on the tool definition:

```json
{
  "type": "web_search_20260209",
  "name": "web_search",
  "allowed_callers": ["direct"]
}
```

Claude then calls web search directly rather than from inside code execution.